**My cleanup job expects an empty body back when it deletes a Claude Tag Bundle credential. Is that what the API sends?**

It isn't empty. When the Claude API's beta Delete Bundle Credential endpoint (`DELETE /v1/organizations/claude_tag/bundles/{bundle_id}/credentials/{credential_id}`) succeeds, it answers with HTTP 200 and a `BetaClaudeTagDeletedBundleCredential` object that confirms the credential was deleted. The object has two fields. `type` is `"bundle_credential_deleted"`, and `bundle_credential_id` is a string with the identifier the credential had. An example response looks like this:

```json
{
  "bundle_credential_id": "bundle_credential_id",
  "type": "bundle_credential_deleted"
}
```

Your job can parse that JSON, check `type`, and log `bundle_credential_id` to record which credential was removed.